A real-estate listings site has two older jobs that write the first words of Claude's reply for it, one on Claude Opus 4.5 and one on Claude Sonnet 4.5. The maintainer is planning an upgrade and hopes to swap only the model names.

That swap isn't enough. Both jobs use a prefill, which is an `assistant` message placed last in `messages` in the Claude Messages API, and the recommended replacements for these two models don't accept one. The requests need rewriting to end with a `user` message.

Timing depends on the platform. On Anthropic-operated platforms, Claude Opus 4.5 is deprecated and Claude Sonnet 4.5 is already retired, and all requests to a retired model fail. Partner-operated platforms decide their own retirement schedules, so a job running on one follows that partner's dates.